When Claude Desktop passes settings to Claude Code, sandbox `allowRead` entries from non-managed settings files may stop applying. One explanation is that Desktop has switched on `sandbox.filesystem.allowManagedReadPathsOnly`, under which only managed `allowRead` entries count. Desktop does this whenever the organization has set the Claude Desktop policy named `allowedWorkspaceFolders`.